**Q: I'm new to Claude's analytics API. How do I see token usage day by day instead of one big total?**

Set the `time_bucket_width` query parameter on `GET /v1/organizations/analytics/usage`, the Claude API's beta Get Token Usage By Dimension endpoint. It accepts `1d`, `1h` or `1m`. The response then has one row per time bucket and dimension combination that has usage, and each row's `starting_at` and `ending_at` are that bucket's bounds.

```
GET /v1/organizations/analytics/usage?starting_at=2026-03-01T00:00:00Z&ending_at=2026-03-15T00:00:00Z&time_bucket_width=1d&group_by[]=model
```

Two rules come with buckets. The `ending_at` parameter becomes required, and the time bucket counts toward `limit`, the rows per page (default 20), so expect more pages. Use an API key with the `read:analytics` scope or an Admin API key. Organizations with HIPAA readiness enabled cannot use this endpoint.